**Letting a teammate go idle with an unfinished task**

An agent team teammate in Claude Code can be allowed to go idle at the end of its turn although its task is still in progress. A `TaskCompleted` hook achieves this with the response below, and a block from a second `TaskCompleted` hook does not override it:

```json
{"continue": false, "stopReason": "Pausing this task for now"}
```

The teammate's transcript records the `stopReason`. One exception matters: when an agent marks the task completed via `TaskUpdate`, the `continue: false` value is disregarded.